**Claude Tag errors that always need a mention**

Some API errors in Claude Tag are followed by an automatic retry, but two never announce one, so the user has to mention Claude in the Slack thread for the work to go on. One reports a timeout and begins "The API request timed out and I stopped after retrying". The other warns of a possibly incomplete reply and begins "An API server error cut my last response short".